A product manager at a travel startup has been told that his team cannot safely reduce its Claude API spend until it can score the booking agent's answers automatically. Nobody on the team has built such a test set, and he wants to know where to learn.

What the team needs is an eval suite: test cases that measure an agent's quality so that a cost change can be checked for regressions. The Claude Cookbook guide "Cost Optimization on the Claude API" does not teach eval building, but it names two starting points for anyone who needs help. One is "Demystifying evals for AI agents." The other is the webinar "Evals for AI agents: how product builders get the most out of every new model."

With an eval and a baseline pass rate in hand, the team can apply cost levers such as prompt caching, the Batch API and model selection.